**Do I need a wet-ink signature on a copyright infringement claim to Anthropic? And whose signature is it supposed to be?**

Ink isn't necessary. A written claim telling Anthropic that a Claude user is infringing a copyright must be signed, but Anthropic accepts either a physical signature or an electronic one. The signer has to be the person authorized to act on behalf of the owner of the copyright interest. The signature is one of six required items in the claim, alongside descriptions of the work and the material's location, contact information, a good-faith belief statement, and a statement made under penalty of perjury.